Linked billing lets a product built on the Claude API bill usage to a customer's Claude Platform organization, and the link needs approval from the customer's side. The person who approves must hold the Admin or Billing role in the customer's organization. That approval takes place on a page that Anthropic hosts. Anthropic announced linked billing as a beta on November 17, 2026.